**Q: I'm new to the Zoom plugin for Claude. If someone asks my Team Chat bot to dig up old messages, which piece actually does the searching?**

The zoom-rest-api skill does. The Zoom plugin, in the anthropics/knowledge-work-plugins GitHub repository, includes a use case titled "AI-Powered Team Chat Bot with LLM Integration", and one of its skill-chaining examples, in which several plugin skills handle one request in turn, covers searching chat history. Its sample command is:

```
/bot find messages about project alpha
```

The flow has three steps. First, zoom-team-chat, the primary skill for chatbot functionality, receives the search query. Next, zoom-rest-api searches chat messages. Finally, zoom-team-chat displays the results with links, so the chat skill handles both the incoming request and the reply.